A plant manager at a packaging company keeps getting two answers to "what hurt us last night?" Maintenance points to one long breakdown, while operators point to a machine that stops briefly all shift. He wants both views on one page, with a cost attached.

The morning-plant-pulse skill in the Claude for Manufacturing plugin covers both views. It joins last night's planning, production and maintenance exports and flags the keys that do not match, sorted by class. From the joined data it computes output against plan and OEE (overall equipment effectiveness), with the three OEE components shown separately. Downtime is ranked two ways, by minutes and by frequency, so the long breakdown and the repeated stops both appear. Losses are priced in dollars, and the report lists the exceptions that need a decision today.